**One pattern for a family of tools**

Suppose a catalog holds `get_user_data` and `get_weather_data`. A single pattern, `"get_.*_data"`, finds both. If descriptions mention "database" before "query" in some tools and after it in others, `"database.*query|query.*database"` covers either word order. When one keyword is enough, `"weather"` picks out tool names and descriptions that contain it. Claude 4.5 and later models write patterns like these in Python `re.search()` syntax when a Claude API request includes the regex tool search variant, `tool_search_tool_regex_20251119`.